Support tickets at a company that hosts virtual trivia nights often say only "I got dropped from the game." Dele, who maintains the Windows client, wants his logs to distinguish a host removing a player from a session timing out.

The Zoom Video SDK for Windows has an enum for this, `ZoomVideoSDKSessionLeaveReason`. The Zoom plugin's Windows API reference (in anthropics/knowledge-work-plugins) gives it six values:

```cpp
enum ZoomVideoSDKSessionLeaveReason {
    ZoomVideoSDKSessionLeaveReason_EndByHost,
    ZoomVideoSDKSessionLeaveReason_HostEndForAll,
    ZoomVideoSDKSessionLeaveReason_KickedByHost,
    ZoomVideoSDKSessionLeaveReason_Timeout,
    ZoomVideoSDKSessionLeaveReason_SessionIdleTimeout,
    ZoomVideoSDKSessionLeaveReason_Default
};
```

Three names mention the host: `EndByHost`, `HostEndForAll` and `KickedByHost`. Two mention a timeout: `Timeout` and `SessionIdleTimeout`. The sixth is `Default`. Every value is written with the full prefix `ZoomVideoSDKSessionLeaveReason_`. Dele builds a lookup table with six entries, one log string per value, so that the two timeout cases stay separate in his reports.